# Field glossary: `state` and `reason` in the Claude Desktop migration file

When Claude Desktop 4.16336.0 or later migrates a user from a cloud provider setup, Claude (third-party), to Claude Enterprise, each entry in `history-import-status.json` carries one of four states. Two of them, `complete` and `in_progress`, describe steps that have all run or that are still listed in `pending`. The other two, `nothing_to_copy` and `unknown`, come with a `reason`.

| `reason` | Meaning |
|---|---|
| `no_third_party_profile` | The user account has no folder of Claude (third-party) chats or sessions. |
| `third_party_profile_removed` | That folder existed, but it was removed once the migration was under way. |
| `third_party_profile_not_recognized` | Claude can't confirm that the folder is Claude (third-party)'s. |
| `no_third_party_sessions` | The folder contains no chats or sessions that Claude offers to migrate. |
| `import_record_unreadable` | The reason given for `unknown`. |

With `nothing_to_copy`, Claude skips any steps remaining in `pending`. With `unknown`, Claude is unable to read its own record of the migration and stops for that user, and the next move is to ask your Anthropic account team.

The wording "offers to migrate" matters, because Claude passes over some Code sessions. Sessions in untrusted folders are one such group. Sessions on an SSH host are another, when the matching folder on the local computer isn't trusted. The `gaps` field, which names steps that migrated only part of what they found, never mentions these sessions. It is equally silent about chats that a user starts with the cloud provider once the migration has happened.